**My agent saves everything to memory files, yet the context window still fills up. Why?**

*I thought the memory tool was the fix for long sessions.*

Memory covers one half of the problem. Claude's memory tool stores information in files that Claude reads back on demand. Keeping the live conversation small is the job of compaction, which automatically summarizes the conversation on the server as it approaches the context window limit and needs no client-side bookkeeping from you.

For a long-running agent, consider enabling both. Compaction holds the active context down, and memory files preserve whatever must survive summarization, such as a decision made hours earlier that the agent will need again.